Some Model Context Protocol (MCP) tools arrive without a description. When you wrap such a server as custom tools for a Claude Managed Agents (beta) agent in Python, the expression `tool.description or tool.name` covers the gap by reusing the name. The rest of the mapping is direct, one `custom` tool per MCP tool, with `cast` passing the schema dictionary through as is:

```python
{
    "type": "custom",
    "name": tool.name,
    "description": tool.description or tool.name,
    "input_schema": cast(Any, tool.inputSchema),
}
```

This dictionary lacks a `permission_policy`, which you need to add. Its type in the Anthropic Python SDK is `BetaManagedAgentsCustomToolParams`, from `anthropic.types.beta`.